**Avoiding stale state and callback leaks on relaunch**

Stale state and callback leaks when an Electron app is relaunched are what releasing Zoom Meeting SDK resources after a meeting is meant to prevent. An app subscribes callbacks after `joinMeeting` or `startMeeting`, and once it has called `leaveMeeting` it should run cleanup. Zoom's partner-built plugin for Claude, kept in anthropics/knowledge-work-plugins, gives this reasoning on its Electron "Lifecycle Workflow" page.